A developer building an internal help desk tool for a university gets tickets asking which rule blocked a Claude request. He can see that a block occurred, but his scanner discarded its reasoning as soon as it answered, so he has nothing to look up.

His scanner is the AI security server for Inference hooks, the Claude Enterprise-only feature in which Anthropic asks an organization's HTTPS service for an allow or deny verdict on each governed request. The server should store each verdict it returns together with that verdict's `reference_id`. Every denial shows up in the Activity Feed as an `inference_hooks_request_denied` activity bearing the same `reference_id`, so the value serves as a join column between Anthropic's record and his own.

In practice, he saves the verdict, its `reference_id` and his scanner's notes in one row. To answer a ticket, he takes the `reference_id` from the activity and queries his table.